# Design note: why Claude Code fails closed on unparseable managed settings

Managed settings are the policy documents an organization deploys to control Claude Code. If one of those documents is present but can't be parsed as a JSON object, Claude Code exits at startup with code 1 and prints the failed source followed by the message:

```text
<source>: Managed settings document could not be parsed as a JSON object; none of its settings are in effect. Fix or remove it.
```

**Rationale.** Claude Code can't enforce settings it can't parse. Starting anyway would mean running sessions without the organization's controls, so the refusal is deliberate. It holds even when a second admin source supplies a valid policy.

**Reach.** The error appears in interactive sessions, `claude -p`, Agent SDK sessions and background sessions. Most subcommands show it too, including `claude doctor`.

**Boundaries.** Three nearby situations don't produce this error:

- A document that parses but has a schema problem doesn't raise it.
- An empty `managed-settings.json` is treated as `{}` and lets Claude Code launch.
- A `managed-settings.d/` directory that exists but can't be listed gets a separate report, `Managed settings drop-in directory could not be read:`, with the underlying error after it.

**Ownership.** The fix belongs to whoever administers the machine, who either repairs the named document until it parses as a JSON object or removes the file, profile or registry value. A user's own settings files neither cause the error nor clear it.